# Worked example: the life of a `clear_at` reminder in a Claude API agent loop

An agent runs on Claude Fable 5.2, a model with preserved thinking, meaning that each `thinking` block is checked against everything sent before it. Requests enable the beta `mid-conversation-system-clear-at-2026-08-21`, which turn-scoped system messages need. The developer wants one reminder to apply after a file edit and to no later turn.

**Request A.** The history ends with a user message holding the edit tool's `tool_result`. After it, the harness appends:

```json
{"role": "system", "clear_at": "next_user_message", "content": "Re-read the edited file before continuing."}
```

The reminder is live for this turn. Suppose the response contains thinking and another tool call. The harness saves the system message and the assistant content to the transcript.

**Request B.** The harness appends a user message with nothing in it but `tool_result` blocks. No person has typed anything, but this message counts as the "next user message", so the reminder clears.

| Position | Message | State in request B |
|---|---|---|
| 1 | user: first `tool_result` | unchanged |
| 2 | system: reminder | cleared, still sent |
| 3 | assistant: thinking and `tool_use` | unchanged |
| 4 | user: second `tool_result` | new |

Position 2 now renders nothing and adds no input tokens. It is still part of the record that the thinking at position 3 is checked against, so the harness sends the same bytes. Dropping it, rephrasing it or regenerating it from current state would invalidate the later thinking.

**After a restart.** The harness reloads position 2 from storage along with the rest. Any mid-conversation `role: "system"` message, turn-scoped or not, is persisted and replayed this way, and a sub-agent's transcript keeps its own system messages under the same rule.